A managing director opens a peer valuation workbook built by someone else and cannot tell where the numbers came from or how they were adjusted. Anthropic's comps-analysis skill, in the market-researcher plugin of its financial-services GitHub repository, requires Claude to include a notes and methodology section with four components.

Data sources and quality records where the data came from, what period it covers and how it was verified, for example cross-checked against 10-K/10-Q filings. The S&P Kensho, FactSet and Daloopa MCP data sources are prioritized if available, for better accuracy and traceability. Key definitions explains how measures such as EBITDA were calculated. Valuation methodology states how Enterprise Value was calculated, which growth rates were used (historical or forward estimates) and any adjustments, such as excluded one-time items. Analysis framework gives the investment thesis, the metrics that matter most and how readers should interpret the statistics.